**Turn-ending statuses on the Managed Agents SSE stream**

`session.status_terminated`, and `session.status_idle` with a stop reason other than `requires_action`, are the events that tell a Claude Managed Agents client to stop. The server-sent events (SSE) stream running out carries no such meaning: it can fail, or close without an error while the turn is still going. Until one of the two statuses has been read, the client reconnects.

```python
def ends_turn(event) -> bool:
    if event.type == "session.status_terminated":
        return True
    return event.type == "session.status_idle" and event.stop_reason.type != "requires_action"
```